`session.call_tool` can return an error, and the Rust Model Context Protocol (MCP) tutorial client (2026-07-28) does not end the query when it does. The client records the failure in its output text and sends it to Claude as a `tool_result` with `is_error` set to `true`. A rejected call is treated as the model's mistake to correct, and every `tool_use` block still needs a matching result.

```rust
let tool_result = match session.call_tool(params).await {
    Ok(result) => result,
    Err(error) => {
        final_text.push(format!("[{name} failed: {error}]"));
        tool_results.push(json!({
            "type": "tool_result",
            "tool_use_id": id,
            "content": format!("Tool call {name} failed: {error}"),
            "is_error": true,
        }));
        continue;
    }
};
```